A research associate supports both a stock team and a bond team. One day she needs analyst estimates, the next a price history, and the next a bond's cashflows. She wants to know where each of these lives.

The LSEG Financial Analytics Plugin, a partner-built plugin in Anthropic's `anthropics/financial-services` repository, gets its data from the LFA MCP Server, and three of that server's domains cover her needs. Quantitative Analytics holds analyst estimates, company fundamentals, equity prices and macro data. Time Series provides historical pricing summaries. YieldBook provides fixed income reference data, cashflows, scenarios and risk analytics. So the estimates come from Quantitative Analytics, the price history summary from Time Series, and the bond cashflows from YieldBook. The plugin's `CONNECTORS.md` file is the complete tool reference when she needs the individual tools.